Answering a paused tool call and displaying agent messages remain your code's work in a Go application on Claude Managed Agents, even when the SDK executes custom tools. The work is split in two. Your event loop reads messages and sends allow or deny for events whose permission is `ask`, and it does not run the tool itself. Alongside it, the session tool runner from `client.Beta.Sessions.Events.NewToolRunner` runs the allowed calls.